Hiding some of a JSON Web Token's claims while leaving the others visible to sandboxed commands is possible in Claude Code on Linux and WSL2. For every verified token in a masked credential file, the chosen top-level payload claims are masked and the token is reassembled with the altered payload. If none of the listed names is found, the `onExtractNoMatch` field determines what follows. The entry must also set `"decode": "jwt"`, and the list needs one name or more. That list is the `maskClaims` array on a `mask` entry in `sandbox.credentials.files`.